**Reading one `usage` object, field by field: thinking on the Claude API**

A Claude API response that includes thinking, the reasoning Claude does before its answer, reports token counts in this shape:

```json
{
  "usage": {
    "input_tokens": 64,
    "output_tokens": 505,
    "output_tokens_details": {
      "thinking_tokens": 163
    }
  }
}
```

**505 is the billed figure.** `usage.output_tokens` is what the response is charged for. The full thinking is inside that number, which explains why it differs from the text you can see.

**163 is a share of 505.** `usage.output_tokens_details.thinking_tokens` states how much of the total went to thinking. Adding the two fields would count the thinking twice. Subtracting leaves 342 output tokens that weren't thinking.

**Progress updates fall outside the 163.** If a response contains progress updates, they are counted in `output_tokens` at full length and excluded from `thinking_tokens`. In this example any such updates would belong to the 342.

**Some work appears in neither number.** Three kinds of additional model call are omitted from both counts: compaction summaries, advisor calls, and the attempts made before a server-side fallback. Each shows up instead as an entry in `usage.iterations`. Those entries carry no thinking count, so the thinking share of those calls can't be read from them.

**Timing matters for streams.** In a streamed response, `output_tokens_details` is delivered once, in the final `message_delta` event. Code that looks for the 163 in any earlier event won't find it.